**Could I get a complete Python snippet for Claude Sonnet 5.5 answering with no up-front reasoning, plus whatever changes if I swap to Haiku?**

This Messages API call with the Python SDK includes no tools, so Claude Sonnet 5.5 returns only text:

```python
client = anthropic.Anthropic()

prompt = "Label this review as positive or negative: The strap broke on day two."

response = client.messages.create(
    model="claude-sonnet-5-5",
    max_tokens=1024,
    thinking={"type": "between_tools"},
    messages=[{"role": "user", "content": prompt}],
)

for block in response.content:
    if block.type == "text":
        print(block.text)
```

Swapping to Claude Haiku 5.5 takes two edits, because the thinking value changes along with the model: use `model="claude-haiku-5-5"` and `thinking={"type": "disabled"}`. The loop that prints text blocks stays the same. Both models turn thinking off only at `high` effort or lower.